**Doesn't restarting Claude Tag wipe its memory of the Slack thread? I figured that alone clears a policy denial.**

It doesn't clear it. `@Claude !restart` begins a new session, but that session rereads the messages still in Slack. Content that your Claude Enterprise organization's AI security server denied through Inference hooks gets picked up again if it's still there.

Order matters. First edit the denied message, or delete it if it's a reply. Then send the command on its own, with no other text:

```
@Claude !restart
```

Post it where Claude was answering: inside that thread if the conversation was threaded, or at the channel's top level if Claude was answering there.